Close-out notes are the free-text remarks in a maintenance history where technicians record what they found. Nobody aggregates that prose, according to a skill in Anthropic's Claude for Manufacturing plugin, which rates the notes as the input with the most signal and the least use. So Claude is directed to read them alongside the rest of the history, the recent sensor readings, the technician's photos and the manufacturer's manual when diagnosing a failure. This instruction is step 2 of `breakdown-to-next-report`.